**Three Fields Compared: What the `ncr-writeup` Skill Records and What It Leaves Empty**

The `ncr-writeup` skill in Anthropic's Claude for Manufacturing plugin writes nonconformance reports. Three fields show how it handles reasoning, gaps in the records and decisions that belong to people.

| Field | What it holds | Purpose |
|---|---|---|
| `scope_reasoning` | The reasoning behind the suspect quantity; required | Shows whether a run-wide or single-part cause was assumed |
| `traceability_complete` | False, with a reason, when lot records are incomplete | Explains why the scope widened |
| `owner` | Null; required | Leaves assignment to a person |

`scope_reasoning` exists because a bare count is ambiguous. A cause that reaches a whole run and a cause that touches a single part point at completely different root causes, and whoever reads the quantity cannot tell from the number which one was assumed.

`traceability_complete` responds to missing evidence. If no lot number was recorded, or the lot was recorded only at the pallet rather than the part, the suspect scope widens and the field goes false with the reason attached. The `root-cause-capa` skill, which works downstream, keeps that wider scope and never re-narrows it.

`owner` differs from the other two in being deliberately empty. Containment actions, the steps that stop suspect parts from moving on, are assigned by a person who knows who is on shift, so the skill does not guess at names.

Quantities get the opposite treatment from owners. Every containment entry cites where its quantity came from, whether a row on the `inventory` tab, a shipment record or a row in `production_output`. This follows rule 6 of the plugin's shared contracts README, under which a derived number carries its provenance.